**Questions and answers: which tab, column or filter to open in TRES Finance**

The `tres-report-advisor` skill in the TRES Finance plugin for Claude Code points to a place inside each report it recommends.

*Where is a quick pass/fail at month-end?* It is on the Summary tab of Ledger Reconciliation (`RECONCILIATION_LEDGER`), the skill's starting report for a close. Asset Roll Forward is simpler when quantity movement is enough and the on-chain comparison is not needed. Cost Basis Roll Forward is added for cost basis movement.

*Which lots are candidates for tax-loss harvesting?* In Cost Basis Stack Per Wallet (`COST_BASIS_STACK_PER_ACCOUNT`), filter for negative unrealized gains using the Unrealized Gain ($) column.

*How can FIFO or LIFO lot ordering be confirmed?* Cost Breakdown (`COST_BREAKDOWN_RAW_TRANSACTIONS`) records the acquisition lot consumed by each disposal.

*Where do staking figures appear?* Current staking positions are in Asset Balances, filtered to Balance State = "Locked" or "Claimable". Individual reward transactions behind a rollup, an aggregated entry, are in Rollup Breakdown.

*What resolves a balance mismatch?* The answer depends on the kind. A gap between on-chain and book leads to the Historical Token/Fiat Reconciliation tabs of Ledger Reconciliation. A change from the previous balance leads to the Previous Amount/Fiat columns of Balance Trends. When the UI and a report disagree, Asset Balances (`RAW_BALANCES`) is the source of truth for current balances. For cost basis against quantity, Cost Basis Stack Per Wallet shows the individual lots, and that stack may differ from the current balance.